A regular expression (regex) is sometimes all a security check at Block consists of, and smaller classifiers play a growing part as well. Many such guardrails are cheap and efficient, sit inside the interfaces employees work in, and do not need the model to take part. Bradley Axen, Head of AI Capabilities at Block, described this approach to Anthropic in October 2026 as getting as much as possible "out of the model loop."